**Is timing my requests the only way to guess whether Claude served my prompt from cache? Java SDK.**

No guessing is needed, because the response reports it. In the Claude Java SDK, call `usage()` on the response and read two methods. `cacheCreationInputTokens()` covers input tokens for cache creation, and `cacheReadInputTokens()` covers input tokens read from the cache.

```java
Message response = client.messages().create(params);

System.out.println("created: " + response.usage().cacheCreationInputTokens());
System.out.println("read: " + response.usage().cacheReadInputTokens());
```

Here `params` is a `MessageCreateParams` with cache control set through `CacheControlEphemeral`. Send the request more than once and compare the printed values: cache reads are what show a hit. If you meant to cache a system prompt, also confirm that it was set with `.systemOfTextBlockParams(...)`, since `.system(String)` cannot carry cache control.